**Q: Can a mod I install change Claude Code's settings files when sec-default is active?**

Mostly not. Under the built-in sec-default mod, a person's mod writes no settings file by `$.fs.write` or by its own Write or Edit. That covers a person's file, a project's, the local one, and `keybindings.json`, which is held as the user file is. The mod also may not remove, move or replace such a file, a folder that holds one, or any link while a settings file is reached by a link. Nor may it run a process, command or script call that names one. Two exceptions exist: an allowed command under way, and the user file under `allowModsToWriteUserSettings`.